A solo founder building a booking app for dog groomers wonders what her own role would be if she handed much of the typing to an AI. Would she still make the decisions? Anthropic's Claude Code product page answers with a division of labor: "You set the direction as the architect and orchestrator, and Claude Code does the work." In practice she describes what she wants, and Claude Code plans, writes code, runs tests, and opens pull requests, which are proposed code changes submitted for review. It can work on several tasks at once. When it reaches a choice that she needs to make before it can keep going, it can surface that decision to her.